**`CLAUDE_STREAM_FIRST_BYTE_TIMEOUT_MS`**

`CLAUDE_STREAM_FIRST_BYTE_TIMEOUT_MS` is a Claude Code environment variable that sets the deadline, in milliseconds, for the first response byte of a streaming request. It is unset by default, in which case Claude Code picks the deadline itself. The variable requires Claude Code v2.1.242 or later.

```bash
export CLAUDE_STREAM_FIRST_BYTE_TIMEOUT_MS=120000
```